**Team Chat API scopes in a Zoom app**

`chat_message:write`, `chat_message:read`, `chat_channel:read` and `chat_channel:write` are the four scopes that the Zoom plugin's team-chat environment setup guide lists for the Zoom Team Chat API, which handles user-level messaging. The plugin lives at `partner-built/zoom-plugin` in the anthropics/knowledge-work-plugins GitHub repository. In order, the scopes let an app send messages, read messages, list channels, and create or manage channels. According to the guide, the developer adds all four manually on the app's Scopes page.